**The missing-`speed` pitfall in client-side fallback**

Client-side fallback is the Claude SDK middleware that resends a refused request to another model from a list of entries. For a request sent with `speed: "fast"`, an entry lacking `speed` is retried at `"fast"` too, and a fallback model with no fast mode rejects that with a 400 error. A `null` speed on the entry, `None` in Python, strips `speed` from the retry:

```python
# Retries at "fast"
{"model": model}

# Retries without speed
{"model": model, "speed": None}
```